**Changing `public_url` for Claude apps gateway on ECS Fargate**

`public_url`, under `listen` in `gateway.yaml`, holds the hostname that Claude Code developers use to reach Claude apps gateway. In the worked AWS example on ECS Fargate, the build copies `gateway.yaml` into the image, so a new value requires three steps: rebuild and push the image under a new tag, register a new task definition revision, and redeploy. Use a fresh `<version>` in the commands and in the `image` field of the task definition file:

```bash
docker build --platform=linux/amd64 \
  -t "${ACCOUNT_ID}.dkr.ecr.${AWS_REGION}.amazonaws.com/claude-gateway:<version>" .
docker push "${ACCOUNT_ID}.dkr.ecr.${AWS_REGION}.amazonaws.com/claude-gateway:<version>"
aws ecs register-task-definition --cli-input-json file://claude-gateway-task.json
```